`inference.headers`, the custom headers setting, needs a cleanup before you upgrade self-hosted Claude Managed Agents from 0.18.0 to 0.20.0. The 0.20.0 server reads each underscore in a name as a hyphen and doesn't start if the result is reserved or repeated. Delete a name such as `x_api_key`, which turns into the reserved `x-api-key`. Where two names differ only by `_` and `-`, retain one of them.